Each customer of an on-call runbook assistant chooses where it reaches Claude: one uses AWS, another Google Cloud, a third Microsoft. The vendor's developer starts sketching a separate module per cloud for costing declined requests, and worries that the rules are still provisional somewhere.

One module is enough. Refusals and fallback pricing, which governs whether a declined request is billed and what a retry on another model adds, is listed as stable on all of these:

- Claude API
- Amazon Bedrock
- Amazon Bedrock (bedrock-runtime)
- Claude Platform on AWS
- Claude Models on Google Cloud (Anthropic managed)
- Claude Models on Google Cloud (Google managed)
- Microsoft Foundry

The billing rules apply on every platform. A refusal partway through the response is billed in any category, and one before any output depends on `stop_details.category`. The billed categories can change even so, and the shared module should allow for that.